Waiting on the engineering queue is a familiar part of the week for a paid social specialist whose small requests always need someone else's hands. Anthropic's January 26, 2026 article on its Growth Marketing team describes the same pattern in Austin Lau's career. For most of it, Lau, a growth marketer at Anthropic, assumed certain tasks were out of his reach. Installing a tracking pixel meant asking an engineer to do it. Getting a custom workflow built meant filing a ticket with support. The article sets this history against what came after he installed Claude Code with no coding experience: within a week he had built a Figma plugin for ad variations and a Google Ads copy workflow himself.